Claude Code has changed what Anthropic's engineers are willing to tackle, according to Anthropic, and the company counts this as an effect beyond speed. Developers now go confidently into unfamiliar parts of the codebase to fix bugs or investigate incidents. Previously they would have delegated that work, because building the necessary context would have taken too long.